**Design note: a personal "sharing rules" file made with Claude**

*Purpose.* In AI Fluency for Scientists, a beta course on Claude Academy, each learner produces a file that records what to do with each kind of research material before it goes to an AI tool.

*Categories.* Every item gets one of four labels: share it, change it first, ask first, or don't share it.

*Who does what.* Claude drafts and the scientist corrects. The course's prompt, used in a claude.ai chat, is:

```text
I'm a [your role] and my work focuses on [your research area]. List the kinds of material I probably handle. For each one, suggest whether to share it with an AI tool, change it first, ask first, or not share it, based on three questions: whose is it, could it identify a person, and does my agreement with the tool cover it?

Let me correct the list. Then give it to me as a file called “sharing rules” that I can download.
```

The prompt opens with role and research area. This matches a broader point of the course: AIs tend to give generic answers unless they have context about your work, and later lessons teach what an AI needs to know and how to make that context persist between sessions.

*Authority.* Claude doesn't know your institution's policy, so any item that you are unsure of should be marked "ask first". The course treats even its own sorting of example cases as non-binding. Institutional policy and your agreements decide, and extra caution is acceptable.

*Storage.* Download the file and keep it where you can find it, because you will give it to Claude later in the course.